**CMEK, Compliance API, Access Transparency: three organization conditions**

CMEK (customer-managed encryption key) setup through the Claude Platform Admin API depends on three conditions that apply to the whole organization:

- CMEK is turned on for the organization.
- The Compliance API is on.
- Anthropic has approved the organization for Access Transparency.

All three come before the create, validate, and attach calls. They are separate from the other prerequisites, which are an `org:admin` access token, a key at a cloud provider, and a workspace that retains data.